**Q: Attribute names for the service, RBAC group and seat tier variants in `anthropic_beta_effective_spend_limits`?**

Each of the three has a single read-only string in this Anthropic Terraform provider data source. The `organization_service` variant has `service`, the `rbac_group` variant has `rbac_group_id`, and the `seat_tier` variant has an attribute that is also called `seat_tier`.

Note that the names follow no single pattern. Only the RBAC group attribute ends in `_id`, the service attribute drops the `organization_` prefix, and the seat tier attribute repeats its variant's name. These definitions hold in both the `items.scope` block and the `items.source` block of each row.